An in-house lawyer at a company buying a smaller rival has been given access to the seller's online folder of deal documents. She needs a list of the problems in them, written the way her team always writes its memos. The diligence-issue-extraction skill, part of the corporate-legal plugin in Anthropic's claude-for-legal GitHub repository, is built for this job. It reads documents from the virtual data room (VDR), pulls out issues according to the house diligence categories and materiality thresholds, and writes the findings in house memo format. She invokes it as `/diligence-issue-extraction` and gives it either a VDR folder path or a category name as the argument. The plugin treats every output as a draft for attorney review rather than a legal conclusion, so she still reviews, verifies and decides.